Perplexity gave its paid users a choice between two Claude models, Claude 3 Opus and Claude 3.5 Sonnet, according to Anthropic's customer story about the conversational answer engine. The two models catered to users who required the most advanced reasoning capabilities and wanted top performance. Offering them was how Perplexity provided paying users with a more premium experience; its free tier used Claude 3 Haiku.